Video input does not call for a different arrangement than still images when Claude Fable 5.1 does vision work as an agent. A developer whose material is footage stores the raw videos in the same place where raw images would otherwise go, next to basic image-processing libraries like OpenCV and PIL. That place is the container the agent can access, which is the setup recommended for getting the full benefit on complex visual inputs.